After two rounds of changes to her leveled chemistry materials, a department head notices that Claude is again asking whether she is happy with everything. She only changed one worksheet this time. Why the repeated question?

It is required by Anthropic's k12-lesson-differentiation skill, from the anthropics/k12-teacher-skills repository. On every output turn, including revisions, Claude asks whether the teacher is satisfied with all four artifacts or wants changes, and the skill says not to skip this satisfaction ask. The four are the teacher-facing differentiation plan and the three student tier documents for below, at and above grade level. The question also determines when the work ends. Step 6 of the skill defines it as complete when the teacher has confirmed satisfaction with all four documents, so approving a single worksheet does not close it.